Reaching the last line of code isn't enough to close a script, the short program that an agent writes to call tools in a Claude Managed Agents session with async tools (beta). Suppose the code completes while one of its tool calls still lacks a result. Unless the server ends the script, it remains in the same state until that call has its result. The name for this state is "open."